**Q: I enabled voice in Claude Code, and when I press the spacebar it types a few spaces and pauses before listening. Bug?**

That is the normal warmup of hold mode, the default push-to-talk mode for Claude Code voice dictation. You hold `Space` to record, and releasing it stops the recording and finalizes the text.

Claude Code recognizes a held key by watching for rapid key-repeat events from the terminal, which takes a moment. The footer reads `keep holding…` during that time and changes to `listening…` when recording is active. The first couple of repeated characters land in the input, but they are deleted automatically once recording begins. A single tap of `Space` doesn't trigger detection and still types a space.